**`{ plugin: /./ }` and `next.event` for Claude Code mods**

`{ plugin: /./ }` is a matcher (the filter passed to `on`) that matches every mod on `ui.press`, `ui.input`, and `ui.select`, both before and from Claude Code v2.1.323. It is useful because, before v2.1.323, a hook with `{ plugin: '*' }` didn't run, while a hook with no `plugin` ran for every mod. For `ui.focus` and `ui.render`, register on `'ui.*'` and check `next.event`, which holds the event's name. In this JavaScript, `hook` is a handler function:

```javascript
on('ui.press', { plugin: /./ }, hook)

on('ui.*', async ($, e, next) => {
  if (next.event !== 'ui.focus') return next(e)
  return next(e)
})
```